A vendor contract is waiting for a signature on the desk of Samuel, operations manager at a landscaping firm. He has just installed the LegalZoom plugin for Claude and wants to know what to do first and what comes after.

The workflow has two stages. First, Samuel pastes or attaches the contract and types the review command:

```
/review-contract
```

This returns an AI-driven risk assessment, which the plugin's listing says includes confidence scores and disclaimers that it does not constitute legal advice. Second, after reviewing that analysis, he uses the attorney-assist skill to schedule a consultation with a licensed attorney for any flagged issues. The second stage requires a LegalZoom Business Attorney Plan. Following this order means Samuel already has specific flagged clauses in hand when he books the consultation.